A single sign-in is what users perform to use their Shippo shipping account from Claude. That sign-in is made with Shippo, and it takes place over OAuth. This is the login method given for the Shippo connector in the Claude marketplace, an integration that lets Claude compare carrier rates, create shipments, validate addresses, and track packages against the user's account with the multi-carrier shipping software.